**Renamed RBAC fields in the Admin API, Claude API version `2026-10-21`**

The Admin API's RBAC endpoints stop returning the old names of three renamed response fields in Claude API version `2026-10-21`:

| Endpoints | Old name | New name |
| --- | --- | --- |
| RBAC groups: create, list, retrieve, update | `roles` | `role_ids` |
| RBAC group members: list, add, and the response to removing a member | `group_id` | `rbac_group_id` |
| RBAC roles: list, retrieve | `name` | `display_name` |

Code that reads these responses must use the new names after moving from `2023-06-01`.